**The Code tab says "This version of Claude Desktop is too old for the Code tab," but Chat works fine and I thought we'd updated. What's going on?**

That message concerns the agent helper, the component of Claude Desktop that contains Claude Code. The helper on your device is older than Claude for Government accepts in Code. This happens for one of two reasons: the app is out of date, or it hasn't downloaded its new helper. The second reason explains how an updated app can still show the message. Chat and Cowork aren't affected, which matches what you see. Update the app, allow `downloads.claude.ai` on your network, and then restart Claude Desktop.